**My agent runs on `claude-haiku-4-5-20251001`. A colleague says I have to move it to a newer model before it can call an MCP server under its own identity. True?**

No upgrade is needed. The feature you're describing is workload authorization grants (WAG), part of Claude Managed Agents on the Claude API, and it works with all models, including `claude-haiku-4-5-20251001`. It is in beta on every model, so a newer model wouldn't change its status either.

Two other things do matter. Your organization has to request access, because the beta is available by request, and your requests need the Managed Agents beta header:

```bash
-H "anthropic-beta: managed-agents-2026-04-01"
```